Priya is building a Windows desktop app with Zoom meetings embedded in it. Her designer asks which AI meeting capabilities the settings screen should have labels for.

The AI Companion guide for the Zoom Meeting SDK on Windows gives her a list. The guide belongs to the partner-built Zoom plugin for Claude in Anthropic's knowledge-work-plugins repository, and its summary table names three AI Companion features:

- `SMART_SUMMARY`, an AI meeting summary
- `QUERY`, AI Q&A about the meeting
- `SMART_RECORDING`, AI-enhanced recording

Priya can plan one label for each. According to the guide, AI Companion features need three things: the feature enabled in Zoom account settings, host privileges to start features, and a meeting in progress (`MEETING_STATUS_INMEETING`). Her code reaches the global AI Companion controls through the controller:

```cpp
IMeetingAICompanionController* aiCtrl = meetingService->GetMeetingAICompanionController();
if (!aiCtrl) return;
```